Usage data for Claude Code can be gathered in an organization's own network and kept on its own retention schedule. The destination is a collector that the organization configures and operates. Each request gets a usage metric stamped by the client, and the metric travels to the collector over OTLP. The relay between client and collector is the Claude apps gateway from Anthropic.